**The 5 GB output cutoff in Claude Code's Bash tool**

The Bash tool in Claude Code has a cutoff on total output: a command whose output passes 5 GB is stopped. This differs from the inline limits, which control how much text reaches Claude. Those are roughly 30,000 characters by default for a valid result and roughly 10,000 for a failure. It is also distinct from the 64 MiB point at which a saved output file is truncated.